**Q: Got a privacy question about our Claude for Work Enterprise account. Where do I read up, and how do I reach Anthropic?**

Start with two resources: Anthropic's Trust Center and its Commercial Terms. Anthropic points customers to them both for more information about using its commercial offerings, such as the Anthropic API, the Console, and Claude for Work (Team and Enterprise plans), and for finding out how to contact Anthropic on a privacy-related topic.

Anthropic's Privacy Policy is a different document, which explains individuals' rights over their personal data. It does not apply where Anthropic processes personal data as a data processor on behalf of a commercial customer, since the customer is then the controller.